**Permissions, Connectors, and Models tabs in the role editor**

Permissions, Connectors, and Models are separate tabs in the role editor for custom roles on Claude Enterprise plans. They exist because custom roles govern more than capabilities such as chat or Claude Code. The Permissions tab configures admin permissions, which give access to administrative areas like billing, identity, or privacy. The Connectors tab configures connectors, such as Slack or Google Drive, that the organization has added. The Models tab configures model access.